Kenji, a bookkeeper, has written instructions, a validation script, an API guide and a report template for Claude, and they sit scattered across his desktop. He needs to know where each belongs. Anthropic's guide to building skills for Claude lays out a skill folder with one required file and three optional directories:

```
your-skill-name/
├── SKILL.md              # Required - main skill file
├── scripts/              # Optional - executable code
├── references/           # Optional - documentation
└── assets/               # Optional - templates, etc.
```

His main instructions go in SKILL.md. The script goes in scripts/, where the guide's examples are process_data.py and validate.sh. The API guide belongs in references/, like the guide's api-guide.md, and the template goes in assets/, like report-template.md. Since only SKILL.md is required, he can leave out any directory he doesn't need.